**Q: I'm new to Claude plugins and not very comfortable in a terminal. A friend said I can sign in to Kemory without installing a command-line tool or copying a key. Is that true?**

Your friend is right. The Kemory Plugin, which gives Claude persistent cross-session memory via Kemory, includes a command for signing in:

```
/login
```

Running `/login` signs you in to Kemory in the browser. The plugin's Claude marketplace listing describes it as having "no CLI to install, no API key to paste." A CLI is a command-line interface, the kind of terminal tool you were hoping to avoid.